Camille, a grant writer, researches funders with Claude in a panel of her browser. At the end of each session she pastes the results into a notes file so that she can pick the work up elsewhere, and she wishes the panel could use the skills and connectors she has set up.

The Cowork side panel in Claude in Chrome removes that workaround. Claude in Chrome is the extension that lets Claude read, click and navigate websites. When its side panel runs as a Claude Cowork session, the sessions are saved to the user's history, move with the user across surfaces, and support the user's skills, plugins and connectors. The side panel runs this way on Pro, Max, Ultra and Team plans. On an Enterprise plan, Camille sees the classic side panel until an owner enables the Cowork side panel for the organization.